Calling the `GET` endpoints of the Plugins API or the beta Connectors API is possible with a scope that belongs to neither API. An Enterprise Admin API key gets that access, along with effective settings, security posture, and organization metadata such as names, types, roles, and groups, from the Compliance API scope `read:compliance_org_data`. Since every Compliance API scope works only while that API is on, turning it off also ends the plugin and connector reads that this scope granted.